For a Claude Desktop session on an LLM gateway to assume 1M tokens regardless of which model ID it uses, the user's choice in the model picker is what counts. Any model ID gets the 1M-token assumption under either of two kinds of entry: the single entry that `prefer1m` or `modelPrefer1mContext` produces, or the entry labeled **1M context window**.